Skill names at an industrial-sensor vendor are generated from product family, region and task, and some reach 90 characters. A few descriptions run to about 1,500. A developer is about to abbreviate them all by hand to fit the server's limits.

On a self-hosted Claude Managed Agents server those limits are settings. `skills.max_name_chars` (`CMA_SKILLS__MAX_NAME_CHARS`) is the longest `name` that a skill's `SKILL.md` file can have. It defaults to `64` and can be raised as far as `255`, so a value of `128` would admit the 90-character names. `skills.max_description_chars` (`CMA_SKILLS__MAX_DESCRIPTION_CHARS`) is the longest `description` in that file, with a default of `1024`, and the vendor's longer descriptions need a higher value.

Both go in the YAML settings file. On Docker Compose, the developer edits `compose.config.yaml`, runs `docker compose restart cma-server`, and confirms that `docker compose ps cma-server` shows `healthy`.